**Q: My `tool_runner` loop works with a single zoom tool. For a second tool, where do I put the if/else that decides which function runs?**

You don't write one. The tool runner in the Anthropic Python SDK (`client.beta.messages.tool_runner`, in the beta namespace) dispatches tool calls by name. Adding a tool takes two steps: decorate another function with `@beta_tool`, which builds its schema from the signature and docstring, and add that function to the `tools` list.

```python
runner = client.beta.messages.tool_runner(
    model=model,
    max_tokens=8192,
    tools=[zoom, second_tool],
    messages=messages,
    max_iterations=20,
)
```

In this snippet, `zoom` is the existing image-magnifying tool from the Claude Cookbook zoom-tool notebook, and `second_tool` is a placeholder for your own decorated function. When Claude requests either tool, the runner matches the name and calls that function.